Four kinds of tool are suggested as extra data sources for a team using Claude as a customer support co-pilot. A CRM is one, a project tracker (the team's issue tracker) is another, and the remaining two are a knowledge base (the team's wiki) and a support platform (its ticketing system). Each is connected in Claude settings. This list of four appears under Configuration in the README of Anthropic's Customer Support plugin, found in the knowledge-work-plugins repository.